A spreadsheet-formula helper keeps a small table of its own that records which turn of each chat was last saved for reuse. The developer planned to consult it before every follow-up, to tell Claude where to resume.

That table can go. With prompt caching in the Claude Messages API, the system automatically looks up the longest sequence of blocks cached earlier and uses it for a follow-up message. The app's job is to resend the conversation and mark the final block of the final message with `"cache_control": {"type": "ephemeral"}` on each turn. A request within 5 minutes reads the earlier blocks from the cache, so the chat keeps its context without the same information being processed again.

One limit applies: if the conversation grows so that the breakpoint lands 20 or more blocks past the last cache write, the prior entry is outside the lookback window and another breakpoint is needed.